An engineer at a freight company has built one AI assistant to check shipment paperwork, and his manager now wants it right on the first attempt, every single time. He wonders whether to add more assistants.

According to Anthropic's guide "Building Effective AI Agents," a single agent should be avoided when the perfect answer is needed on the first try, 100% of the time. For complex problems or the highest level of accuracy, the guide points to a multi-agent architecture, where several specialized agents divide the work.

It adds a check before making that move. The engineer should first consider whether giving his one agent specialized skills, modular packages of domain knowledge and workflows, might reach the accuracy target more efficiently. The guide puts that question ahead of scaling to several agents.